One mismatch explains more failed Anthropic token exchanges than any other cause on the SPIRE side: the issuer a token claims differs from the URL registered as the federation issuer for Claude API access. Decode the workload's JWT-SVID, read its `iss` claim, and hold it against the registered URL. When they disagree, check the SPIRE Server configuration value that produces `iss`, which is `jwt_issuer`.